`x-ratelimit-tokens` is the header that holds the token limit in responses from the Claude API's OpenAI SDK compatibility layer, the feature that lets an official OpenAI SDK call Claude models. It takes the place of OpenAI's `x-ratelimit-limit-tokens`, which the layer does not return. The related headers `x-ratelimit-remaining-tokens` and `x-ratelimit-reset-tokens` keep their OpenAI names and are fully supported.